The logs of a veterinary-supply ordering bot show two lines for one pet-store chain: a timeout while finishing the Claude account connection, then `invalid_grant` on the second try. The on-call developer can't tell whether the connection exists.

With Linked billing (Claude Platform OAuth, beta), that pair of results calls for a lookup in the Claude Console. Your User profiles page shows Admin members whether the chain's profile is **Linked**, and your app's **Overview** tab lists it under **Linked customers** if so.

If it isn't linked, start again from the pushed authorization request, the step that begins the approval flow.

If it is linked, the lost response held the connection ID and OAuth tokens, and you don't have them. For `billing:attribution` alone, have the customer approve again with that scope. If you also asked for `offline_access`, follow the procedure to link a customer again.